**Q: I'm streaming with the Anthropic C# SDK and want to tell two failures apart: an error the service sends partway through a stream, and the network request itself failing. What do I get for each?**

They have separate types. When an `error` event arrives inside an otherwise successful stream, the SDK represents it as `AnthropicSseException`. It belongs under `AnthropicServiceException`, the type for errors that the service itself reported.

A transport failure becomes `AnthropicIOException`, which wraps the underlying `HttpRequestException`. The client counts this one as retryable.

Both derive from `AnthropicException` in the `Anthropic.Exceptions` namespace, so you can handle them with separate `catch` clauses or let one clause for the base type take both.